To add durable, cross-session memory for Claude from the command line, a single line is enough:

```
curl -sSf https://raw.githubusercontent.com/Perseus-Computing-LLC/perseus-vault/main/scripts/install.sh | sh
```

What it downloads is an install script hosted in the GitHub repository Perseus-Computing-LLC/perseus-vault, which `sh` then runs. The software that this line sets up is Perseus Vault, a memory plugin listed in the Claude marketplace.